`organization.retrieve()`, called on the Python SDK's default client, reads an organization's `id` and `name` through the Claude Admin API. The code is identical for an Admin API key and for an access token, because the client picks up the credential from the environment: the key from `ANTHROPIC_API_KEY`, the token from `ANTHROPIC_AUTH_TOKEN`. If both variables are set, the key is the one sent.

```python
client = anthropic.Anthropic()

organization = client.organization.retrieve()

print(f"id: {organization.id}")
print(f"name: {organization.name}")
```